**The team and users tags of the Zoom Scheduler API**

The team tag and the users tag each contain a single operation in the Zoom Scheduler API, per the Scheduler reference of the Zoom plugin for Claude. The team operation has the summary "List team", and the users operation has the summary "Get user" and takes a `userId` in its path.

```
GET /scheduler/teams           Listteam
GET /scheduler/users/{userId}  get_user
```